Type the Agent Proxy key and every password by hand in your own terminal, and look over each change before it is executed. Those precautions apply when you get help setting up the self-hosted Agent Proxy, which is in public beta, from the Claude Code CLI, a tool able to read the setup pages and guide you through them. Whether a given command runs with no prompt depends on the permission mode you are using.